A product manager at a developer-tools company is unsure whether swapping in a newer model is worth the effort and looks for a case where it clearly mattered. For Graphite's AI code reviewer, Anthropic's case study calls the release of Claude 3.5 Sonnet a decisive breakthrough. Graphite scored models on an eval, a test set of pull requests with known bugs. Lead AI Engineer Alyssa Baum said of Claude 3.5 Sonnet, “Not only did our eval performance skyrocket, but it identified bugs in our test dataset that we hadn’t even realized were bugs.” Graphite did not stop at the eval. It also ran A/B testing, comparing versions side by side, and that confirmed Claude's superior performance.